**Telling Claude which lines describe the athlete**

For a meal plan to fit a particular athlete, Claude has to recognize the athlete's details as outside input that shapes the plan. A prompt template can signal this by listing height, weight, goal and dietary restrictions together and enclosing the list in a descriptively named pair of XML tags:

```
<athlete_information>
- Height: {prompt_inputs["height"]}
- Weight: {prompt_inputs["weight"]}
- Goal: {prompt_inputs["goal"]}
- Dietary restrictions: {prompt_inputs["restrictions"]}
</athlete_information>
```

Each expression in curly braces is replaced by a value from `prompt_inputs`, and the name `athlete_information` identifies the whole block for Claude.